Which allowlist should a hostname go in on a self-hosted Claude Managed Agents server? Ask what connects to it. If a sandbox calls the public host through the egress gateway, the name belongs in `egress.allowed_hostnames`, which needs the gateway enabled. If the host runs an MCP server that the Managed Agents server connects to, it belongs in `mcp.allowed_hostnames`, without which no MCP connection is possible. The two settings are separate, each starts with no default value, and each expects the hostname spelled exactly.